A greeting card generator counts declined requests with a shortcut: if the response's extra explanation field is filled in, it adds one to the tally. The numbers looked right for months. Then the team switched on a beta for long jobs, and suddenly every card in those jobs was counted as declined.

The field is `stop_details` in the Claude Messages API response. Ordinarily it is `null` for every stop reason other than `refusal`, which is why the shortcut worked. Requests that enable Resumable Messages, the beta in which one turn can span several requests, are the exception. There, every response has `stop_details`, and its `type` repeats the `stop_reason` value.

A test on the stop reason holds in both cases. In Python:

```python
if response.stop_reason == "refusal":
    declined_count += 1
```